**I just noticed Projects in Claude and I'm drawing a blank on what to make. What do people set one up for?**

Three example uses of a Claude project are a customer hub, a research buddy and a feedback generator. What they share is a reliance on stored knowledge. A project holds the reference materials Claude needs to understand your work, and Claude draws on the uploaded files in every chat within that project. A customer hub, for instance, could hold customer profiles, and a research buddy could hold research documents. If your idea is more about a procedure, such as drafting blog posts the same way each time, it fits a Skill, which defines a process for Claude to execute.